Why would a hotel pricing agent lose its cached prompt on nearly every step? It runs a few slow demand forecasts, makes dozens of quick room lookups, and has old tool output cleared automatically.

The forecasts are async tools on the Claude Messages API: calls answered with `status: "running"` and completed by a later result. Context editing is supported alongside them, but `clear_tool_uses_20250919` leaves every async call and all of its results in place, even once the call has ended. Those results can hold the prompt above the `input_tokens` trigger, which is the default trigger. Each new ordinary result, such as a room lookup, can then cause an older one to be cleared, and every clearing invalidates the prompt cache.

Set `clear_at_least` so that clearing happens in larger batches.